**Q: Wouldn't it help a new owner if Claude explained how great HubSpot or Gmail is when suggesting what to connect?**

The smb-onboard skill in Anthropic's Small Business plugin says it would not. It tells Claude to describe the capability the owner gains rather than pitch the platform. The skill's gotchas file reasons that owners already know what HubSpot, QuickBooks, Gmail and Calendar do. A recommendation written like a product page, such as "HubSpot — One place for every lead, customer, deal, and conversation…", lands as an ad rather than as advice. The file says the owner then tunes out exactly when their attention is needed, and it describes its bad example as reading like marketing, with the owner being sold to.